A Claude Enterprise organization can apply its HIPAA organization setting and still leave the combined chat and Cowork experience switched off, since one does not require turning on the other. The experience that brings chat and Cowork together is called unified Claude, and it is a product experience. The organization setting is called the unified HIPAA configuration. Both names contain the word "unified," which makes them easy to confuse.